**Writing a fake Claude server for integration tests. Which response headers should it send to exercise the Java SDK's retry paths?**

Two headers affect retries in the Anthropic Java SDK. `x-should-retry` takes `true` or `false` and decides whether a retry happens, overriding what the status code would otherwise imply. `retry-after` controls timing: between attempts, the SDK waits as long as that header says. When `retry-after` is absent, the SDK falls back to a short exponential backoff.

Useful cases for your fake server are a 5xx response with `x-should-retry: false` (no retry), a 429 with `retry-after` (the SDK waits as instructed), and a 429 with neither header (retry after backoff). Expect up to two retries per call by default.